Whichever Zoom Team Chat API an app uses, whether the Team Chat API that sends as a user or the Chatbot API that sends as a bot, two credentials are always required, according to the `build-zoom-team-chat-app` skill in Anthropic's knowledge-work-plugins GitHub repository. A developer opens the app in the Zoom Marketplace and looks under App Credentials → Development to find them: the Client ID and the Client Secret.